A music streaming assistant has a generic loop that answers every tool-like block in Claude's response. After the developer lets Claude look up tools from a large catalog, follow-up requests start getting rejected. The loop has been replying to an ID that begins with `srvtoolu_`.

That ID belongs to the Claude API's tool search tool, available on Claude 4.5 and later models. Claude's call to it arrives as a `server_tool_use` block:

```json
{
  "type": "server_tool_use",
  "id": "srvtoolu_01ABC123",
  "name": "tool_search_tool_regex",
  "input": { "pattern": "playlist" }
}
```

Anthropic's servers run the search, so the application has nothing to execute. A `tool_result` must never be returned for a `srvtoolu_...` ID, and the API rejects a request that includes one. The loop should answer only `tool_use` blocks, Claude's calls to the app's own tools, and pass the assistant content back unchanged.